**Sessions in the Console**

The Sessions area of the Console gives a live view of a Claude Managed Agents session, the running agent instance inside an environment. Opening a session there shows every event, every tool call, and the token counts as the run proceeds. Each session's trace has its own address, built from the session ID:

```
https://platform.claude.com/sessions/{session_id}
```